A consultant's engagement has paused, and he wants to use his regular Claude account on the same laptop for a while. He's about to delete the client setup's folders, thinking that it's the only way back, but he'd like to keep those conversations.

He doesn't need to delete anything. To return from Claude Desktop on third-party (3P) to standard Claude Desktop without removing data, he clicks **Or sign in with Claude.ai** on the sign-in screen. If the organization uses the Enterprise Admin Console, he clicks **Return to Claude.ai sign-in** instead.

If he also wants to remove the locally authored 3P configuration, he deletes the `configLibrary/` directory. He should leave the application-data directory alone: apart from SSH remote sessions and any export or copy, 3P conversation history exists only on the device, and deleting it is unrecoverable.